**How Claude Code words a failed connection**

Connection failures in Claude Code are network errors, and the wording points to what went wrong. A refused, unreachable, unrouted, proxy-blocked or lost connection shows as `Connection refused —`, `Can't reach the API server —`, `No internet route —`, `Couldn't connect through your proxy`, or `Connection dropped`, each accompanied by a parenthesized error code. The category also holds `INVALID_PURPOSE` seen during setup or `/login`, `Unable to connect to API (INVALID_PURPOSE)`, and plain `Unable to connect to API`.